An audit tool written in Go for a fitness-club franchise prints, for each credential in a Claude Tag Bundle, the URL paths that receive it. For a few credentials `PathPrefixes` is `nil`, and the tool labels them "all paths".

That label is unsafe. The Claude Tag API (beta, Claude Enterprise organizations only) doesn't show which paths a read-only credential matches. A read-only credential is one that the API can read but not update or delete, and its `path_prefixes` is always `null`. It is an empty list, not a returned `null`, that matches every path.

The field is `PathPrefixes` in C# and Go and `pathPrefixes` in Java and PHP. The missing value is `nil` in Go and Ruby, `None` in Python and Rust, and `Optional.empty()` in Java. When `ReadOnly` is `true`, the tool should print "check paths in claude.ai".